**My teammate says `"default"` in server-side fallback means one fixed backup model for Claude Opus 5.6. True?**

No. With server-side fallback (beta), setting `fallbacks` to `"default"` hands the choice to the refusal's category, the label that says which kind of request the safety classifiers declined. The retry model follows from that category, so no single model is guaranteed.

A retry isn't guaranteed either. If the category of a given Claude Opus 5.6 refusal has no default model, the refusal stands and comes back to your code with `stop_reason: "refusal"`. To choose the models yourself, set `fallbacks` to a list of permitted ones. Either form needs the `server-side-fallback-2026-07-01` beta header and a supported platform.